# Questions before adopting Resumable Messages

**Is it generally available?**
No. Resumable Messages, which lets a Claude response pause so that a later request can continue the turn, is in beta and uses the header `resumption-2026-10-08`.

**Do I have to stream?**
No. A request with the feature enabled can pause in either mode, streaming or not.

**Which cloud platforms offer it?**
Besides the Claude API, the beta runs on Microsoft Foundry, Claude Platform on AWS, Amazon Bedrock, and Claude Models on Google Cloud (Google managed and Anthropic managed alike).

**My application calls Converse on Amazon Bedrock (bedrock-runtime). Will it work?**
Not through Converse. On bedrock-runtime, InvokeModel is the only route. Resumable Messages on Amazon Bedrock is also unavailable in AWS GovCloud.

**Is my model supported?**
The supported IDs are `claude-opus-4-8`, `claude-haiku-5-5`, `claude-sonnet-5`, `claude-sonnet-5-5`, `claude-sonnet-5-6`, `claude-opus-5`, `claude-opus-5-5`, `claude-opus-5-6`, `claude-fable-5`, `claude-fable-5-1`, `claude-fable-5-2`, `claude-mythos-5`, `claude-mythos-5-1` and `claude-mythos-5-2`.

**Does every cut-off response come with a way to resume?**
No. Resuming is possible when `stop_details.resumption` has the type `available`, which comes with a token. A response can stop with `max_tokens`, `server_timeout` or `pause_turn` and report a different type, such as `unavailable`. A stop at `model_context_window_exceeded` without an `available` token also needs handling as a response with no token.

**How do I know that the turn is finished?**
When there is no `available` token and `stop_reason` is a value such as `end_turn`, the turn has ended.